**Verifying the egress rule for self-hosted Claude Code runners**

Self-hosted Claude Code runners that use the self-hosted Agent Proxy, which is in public beta, run under an egress rule, a network rule that limits what a runner can reach. You test that rule on a throwaway runner: a container or VM started from the runner image, under the same rule as your real runners and with the same hosts entry. If the throwaway is a VM, leave off the outbound rules of any firewall outside the VM, so that the egress rule is the only thing blocking traffic.

The test is a Bash script saved as `egress-check.sh`. Run it from your own shell on the throwaway runner, as the runner's user and outside any session. It confirms that the proxy answers and that other paths, such as DNS, outside hosts and cloud metadata, are closed.

The paths that must be closed include:

- a name lookup of `example.com`
- DNS over TCP and over UDP to port 53 of the resolver set in `DNS_IP`
- `1.1.1.1` and `2606:4700:4700::1111` on port 443
- ping to `1.1.1.1`
- the internal host set in `UPSTREAM`

The node or host addresses (`NODE`), the Kubernetes API (`KUBE_API`, which also adds a ping to `127.0.0.1`) and local SSH (`LOCAL_SSH`) are tested unless their values are `none`.

For the path that must be open, the script runs `openssl s_client` against `PROXY_HOST:PROXY_PORT` with `-verify_return_error`, and passes when the proxy presents a trusted certificate. It uses `-verify_hostname` when `PROXY_HOST` is a name and `-verify_ip` when it is an IP address.

Each check prints one line that starts with `PASS` or `FAIL`. The exit status is 0 when everything passes, 1 when any check fails, and 2 for a setup problem such as an unset value or a missing program.